Traded volume and trade counts over 1-hour and 24-hour windows, open interest, current and latest bid/ask pricing, events with their outcomes, and per-outcome OHLC (open, high, low, close) price history can all be retrieved in Claude as structured prediction market data. A user gets them by asking about a topic's markets, one specific event or a price history. The connector that answers these requests is Lukka Prediction Markets Data MCP.